The permission mode in effect stays in place when a Claude Code user selects a prompt that predates a resume or a `/branch`. A prompt from plan mode behaves differently and still switches plan mode on. Claude Code 2.1.354 made this change, tracked as anthropics/claude-code#104342, to the `/rewind` command.